Claude Opus 4.6 needs less pushing toward tools than its predecessors. Tools that undertriggered on earlier models are likely to fire appropriately now, so leftover encouragement like "If in doubt, use [tool]" causes overtriggering and should be removed. Blanket defaults should become targeted guidance:

```text
Before: Default to using [tool]
After:  Use [tool] when it would enhance your understanding of the problem
```

If the model remains overly aggressive after these edits, a lower `effort` setting in the Claude API is the fallback.